An editor at a news site, Gabriel, asks the developer of the newsroom's fact-checking agent a question: can the agent follow links that reporters paste into chat, links from search results, or both?

The answer lies in `url_sources`, an optional attribute of the `web_fetch` config in `anthropic_beta_bedrock_agent`. That resource belongs to the Anthropic Terraform provider (public beta) and defines a Managed Agents agent on Amazon Bedrock. `url_sources` sets which sources contribute URLs that the tool may fetch, and omitting it allows every source. The developer never set it, so both kinds of link qualify.

To narrow it, there are three optional nested attributes: `user_input` for URLs in the text of user messages, `server_tool_results` for results of `web_search` and `web_fetch`, and `client_tool_results` for results of custom tools. Each one defaults to "all".